**A Claude Code cloud session can't reach a domain**

If a cloud session fails to reach a host under the unified HIPAA configuration on Claude Enterprise, the reason is that an Owner controls the reachable domains. An entry written as a wildcard is skipped by cloud sessions, and so is an internal name such as one ending in `.local` or `.internal`. This limit holds even with cloud sessions turned on. The developer's way forward is a request to an Owner, who can allow the domain under its exact name.